Step 1 of Task 2 in Anthropic's initiating-coverage skill is called Extract Historical Financials. For a public company, it tells Claude to go to SEC EDGAR, search by company name or ticker, download the latest 10-K (the annual report), and navigate to Item 8: Financial Statements and Supplementary Data. If the historical financials have already been extracted, Step 1 is skipped and work moves on to Step 2.